**Toggl Time Tracker plugin for Claude: separate skills for timers and for reports, right?**

No, it ships with a single skill, named `toggl`, and that one skill handles both. The skill's description begins "Track time and pull reports from Toggl Track," and then says to use it whenever the user wants to start a timer, stop a timer, log time, check what's running or see time reports. Timer control, time logging and reporting all sit in that same `toggl` skill, which is the only item the Claude marketplace lists under what's included in the Toggl Time Tracker plugin.